A tutoring app built on the Claude API seems to lose its train of thought halfway through long algebra sessions on Claude Fable 5.1. The developer has chat logs showing only visible text, and nothing looks wrong in them.

The likely cause is preserved thinking. On Claude Fable 5.1, each `thinking` block carries a `signature` recording the system prompt, tools and earlier messages that produced it. If the app rewrites any of those between requests, later reasoning is dropped or the request fails.

To find the edit, the developer captures the exact request bodies of a few normal sessions. That means every request, in send order, as the JSON went over the wire. Assistant turns must keep their `thinking` blocks and `signature` values exactly as the API returned them. Comparing consecutive bodies then shows what changed in history that had already been sent.